In Enterprise Frontier Safeguards (EFS), a beta offering from Anthropic, the term "customer-owned storage" describes where a workspace's data lives. The data goes to a bucket in your own cloud account, and that bucket takes the place of Anthropic-managed storage. Two kinds of bucket are covered: Amazon S3 and Google Cloud Storage. In both cases you create the bucket yourself.